A financial analyst has been copying the words out of quarterly reports and pasting them into his prompts. The summaries he gets never mention the revenue bar chart on page six, because the chart was never part of the pasted text. Sending the whole file through the Claude API as a base64 PDF document block fits his need, since this approach works for both the text and the visual elements of a PDF, such as charts and graphs. With the Anthropic Python SDK, he encodes the report and builds the message content:

```python
import base64

with open("q3-report.pdf", "rb") as pdf_file:
    base64_string = base64.standard_b64encode(pdf_file.read()).decode("utf-8")

content = [
    {"type": "document", "source": {"type": "base64", "media_type": "application/pdf", "data": base64_string}},
    {"type": "text", "text": "Summarize the report, including its charts."}
]
```

He places `content` in a user message and sends it with `client.messages.create`.